**Q: First thing `FlexibleOrchestrator.process()` does in the Claude Cookbook orchestrator-workers recipe?**

It asks the orchestrator, the central LLM that plans the subtasks, how to split the job. In the Python recipe, published December 19, 2024, step 1 of `process(task, context)` fills the orchestrator prompt template with your task and any context values, then makes one call:

```python
orchestrator_input = self._format_prompt(self.orchestrator_prompt, task=task, **context)
orchestrator_response = llm_call(orchestrator_input, model=self.model)
```

`_format_prompt` runs `template.format(**kwargs)` and raises a `ValueError` if the template needs a variable that you did not supply. `llm_call` is the recipe's helper that sends a prompt to Claude and returns the text response. The model defaults to `claude-sonnet-5-5`. No worker is called until this single planning reply has come back and been parsed.